`zoom-meeting-sdk-windows_x86_64-{version}.zip` is the archive name under which the Zoom Meeting SDK for Windows is downloaded, according to the `zoom-meeting-sdk-windows` skill in the partner-built Zoom plugin in Anthropic's knowledge-work-plugins repository. The `{version}` part is a placeholder for the SDK version. The skill says to get the file from the Zoom Marketplace at marketplace.zoom.us and extract it, which is the first step of its quick start for embedding Zoom meetings in native C++ Windows applications.